Overnight playtests of a board game use several agents that simulate players and tally scores. Each morning the designer finds the run paused, waiting for someone to approve a handful of harmless tool calls.

Claude Managed Agents (beta, header `managed-agents-2026-04-01`) lists the pending calls in the idle event's `stop_reason.event_ids`. Inside the event loop of the tool confirmation handler, the client can allow each one. In this Python SDK code, `stop` holds the event's `stop_reason`:

```python
for event_id in stop.event_ids:
    client.beta.sessions.events.send(
        session.id,
        events=[
            {
                "type": "user.tool_confirmation",
                "tool_use_id": event_id,
                "result": "allow",
            }
        ],
    )
```

Use this loop only in a session that has no custom tools and doesn't run in a self-hosted sandbox. Timing matters too: confirming a subagent's call before its own event has reached the primary (session-level) stream can return a 400 error.